A developer's agent reads supplier reports in batches and writes a note after each batch. She assumed that once the note existed, the reports no longer mattered, yet her token counts never fall. Taking notes does not remove the documents from the conversation. The Claude Cookbook's context engineering notebook (March 20, 2026) showed this in a baseline run without context management: by the end, the model was carrying hundreds of thousands of tokens of file contents on every turn, and most of that material was documents the agent had already processed and taken notes on. Context stood at 166,043 tokens on the turn of the first note and at 168,242 on the next. For her workload, the Claude API's tool-result clearing fits, because it drops old, re-fetchable tool results and preserves the record of the calls.